Two paralegals at different firms compare notes over lunch. One describes asking Claude to search the wording inside her case files and pull out a clause. The other wants to know whether he can count on the same thing, since both offices use the same practice software.

He can't assume so without checking. Both would be using the 8am MyCase plugin, which connects Claude to MyCase, 8am's legal practice management software. Finding and reading case documents is among the things attorneys and staff can ask for, but the plugin's listing attaches a condition: "Document text extraction and document content search depend on your firm's MyCase plan." Those two features, pulling the text out of a document and searching what documents contain, may therefore differ from firm to firm. His first step is to find out which MyCase plan his firm has and whether it covers them.